Marcus is adding a Slack lookup to an operations agent that already has a large catalog, and he is about to call it `query_slack` because it is short. A teammate suggests `search_slack_messages` instead.

The teammate has the better name for the Claude Agent SDK. With tool search, which is on by default on supported models and platforms, the agent doesn't see every definition upfront. It searches the catalog on demand, and the search is matched against tool names and descriptions. A descriptive name such as `search_slack_messages` surfaces for a wider range of requests than `query_slack` does. Since a search returns up to five of the most relevant tools by default, Marcus picks the longer name to make the tool discoverable across more kinds of requests.